**Resumable Messages in brief**

Resumable Messages lets an application continue a long Claude response from the place where it stopped. The feature belongs to the Messages API, and the continuation works with a resumption token. A lengthy report that ended partway through is an example of a response that Resumable Messages can carry forward from its stopping point.